**Sharing a Claude Code plugin with everyone who clones a repository**

A team that commits a plugin to `.claude/plugins/` in its repository will find that Claude Code never picks it up from there, since that project directory isn't scanned. To distribute a plugin with the repository, use one of the two supported routes. The first is to move the plugin folder under `.claude/skills/`. The second is to add an entry for the plugin to the `enabledPlugins` setting in the repository's `.claude/settings.json`.